The S2S (Server-to-Server) OAuth with Redis example in the Zoom plugin for Claude installs five Node.js packages with a single command:

```bash
npm install express redis axios query-string dotenv
```

In the example's code, `express` runs the app, `redis` provides the cache client, `axios` sends the HTTP requests to Zoom, `query-string` builds the form-encoded body of the token request, and `dotenv` loads environment variables.